Webhook notifications from Claude Managed Agents (beta) have stopped arriving, and you want to know why. One possibility is auto-disable, and the endpoint's machine-readable `disabled_reason` names the cause. The endpoint may have returned a `3xx` redirect, its deliveries may have failed without a break for a sustained period, or its URL may have resolved to a non-public IP address when Anthropic connected. That last case disables it immediately and reads `auto-disabled: endpoint URL resolved to an invalid address`. All three are reversible by resolving the issue and re-enabling the endpoint in Console, unless a new endpoint has replaced it.